The Spotify plugin for Claude covers spoken audio as well as music. Among the abilities named on its Claude marketplace listing is finding podcasts and audiobooks that match a user's interests. Discovery of these two formats takes place within the Claude conversation, alongside the plugin's recommendations of songs, artists and playlists.